**`permissionDecision: "deny"` in Claude Code hooks**

`permissionDecision: "deny"` is the value a Claude Code hook returns to block a tool call. It holds even in `bypassPermissions` mode or with `--dangerously-skip-permissions`, since `PreToolUse` hooks fire before any permission-mode check in every mode, including `dontAsk`. Users therefore can't escape the policy by changing their permission mode. One exception exists: a mod can approve a blocked call when the machine has no managed settings and no `managed-mcp.json` file, and the session doesn't use `/login` credentials for a Team or Enterprise plan.